**So my MCP server does some slow work and the connections just sit there open forever, which I'd love to avoid. Am I allowed to hang up on the client partway through?**

Under SEP-1699, yes, with one precondition. This Model Context Protocol (MCP) proposal, created on 2025-10-22, says that a server on the Streamable HTTP transport MAY disconnect at will at any point after it has sent an event ID to the client. An event ID is the `id` field of a server-sent event (SSE), which the client uses as `Last-Event-ID` when it reconnects.

The permission exists so servers can avoid long-running connections. You SHOULD also send a `retry` field telling the client how long to wait before reconnecting. SEP-1699 preserves the design as accepted, so verify against the current MCP specification.